A new analyst at a genomics core facility runs several kinds of single-cell models in a week, and each one fails differently: one loss turns to NaN, another run leaves samples unmixed, a third transfers labels badly. She wants one document to check before searching forums.

The scvi-tools skill in the Bio-Research plugin, part of Anthropic's GitHub repository anthropics/knowledge-work-plugins, includes such a document at `bio-research/skills/scvi-tools/references/troubleshooting.md`. It describes itself as a consolidated guide for diagnosing and resolving common issues across all scvi-tools models. Its training part covers NaN loss, failure to converge and overfitting. Its integration part covers batches that don't mix, over-correction and one batch dominating clusters. A model-specific part handles poor label transfer in scANVI, noisy protein signal in totalVI, poor clustering in PeakVI, mismatched cell counts in MultiVI and poor deconvolution in DestVI. Each entry gives its fixes as Python code.